# Troubleshooting: Claude Code auto mode and missing server verdicts

In auto mode, Claude Code can have the server review risky actions within the session's model requests, and the server's answer for an action is its verdict. The entries below cover cases in which that review goes wrong.

**Symptom: actions are denied with no verdict.**
Claude Code refuses to run an action unreviewed, so a missing verdict means a denial. On every kind of connection, this follows when the response stops before the review results arrive, or when they arrive in a form Claude Code can't read. An LLM gateway or proxy can produce both problems. On a direct connection to the Anthropic API, a failed server check, such as a timeout, has the same result.

**Symptom: the denial says `a hook changed this call's input after auto mode reviewed it`.**
A hook or mod altered the action's input after the server's review, and Claude Code can deny such an action with no verdict. This wording appears in interactive terminal and VS Code sessions connected directly to the Anthropic API.

**Symptom: Claude Code sends its own classifier requests.**
The server isn't reviewing the session: either responses finish with no review results, or the server has said that it doesn't review this session. Suspect first a gateway or proxy that strips the review request or results, or a platform, region, or credential that lacks server-side checks so far. The fallback requests are billed on some accounts.

**Fix when the gateway is at fault.**
Ask its operator to pass both the review request and the results through. While you wait, switch to Manual mode if auto mode denies actions. Sessions that can't prompt you, such as `-p` runs, also need allow rules for the actions Claude should take.